Tracking error and the active contribution behind it show what an allocation difference does to a portfolio. They come from a benchmarked call: the risk read is run against the closest model returned by the allocation read. That call follows the platform's allocation, risk, scenario and fund-health reads, all of which wait until a saved portfolio exists on an analytics platform such as BlackRock Advisor Center. The sequence is laid out for Claude in `/pre-meeting`, a skill of Anthropic's Claude for Financial Advisors plugin.